A compiler engineer has uncommitted work in her main checkout and wants Claude Code to try a risky refactor somewhere separate. She would like her helper agents kept apart in the same way, with her own setup steps run around them.

Claude Code 2.1.49 added the `--worktree` flag, short form `-w`, which starts Claude in an isolated git worktree:

```bash
claude --worktree
```

The same release let subagents use `isolation: "worktree"` to work in a temporary git worktree. Version 2.1.50 extended this to agent definitions, where `isolation: worktree` lets an agent declaratively run in an isolated git worktree.

For her setup steps, 2.1.50 added the `WorktreeCreate` and `WorktreeRemove` hook events. They enable custom VCS (version control system) setup and teardown when agent worktree isolation creates or removes worktrees.